A backend developer gave Claude Code sessions a powerful API token and counted on read-only methods and a few blocked paths in the Claude Tag bundle to keep it harmless.

Method and path limits aren't sufficient alone. A host can accept requests that the bundle doesn't allow if it honors overrides, such as an `X-HTTP-Method-Override` header or a `_method` parameter, or if it ignores letter case or `;` parameters.

She strengthens the setup with three changes:

- At the service itself, she limits what each credential is permitted to do.
- In the bundle, she allows only the paths that sessions need, and stops blocking part of a prefix.
- For sessions that go through the self-hosted Agent Proxy (public beta), she also strips override headers.